# How to work with `/commit` in the Commit Commands Plugin

`/commit` is a slash command from the Commit Commands Plugin for Claude Code. It reviews your staged and unstaged changes, drafts a message, stages the relevant files and creates the git commit. These steps follow the advice in the plugin's README.

**1. Confirm there is something to commit.** The README's troubleshooting entry for `/commit` concerns an empty commit, and it traces the problem to having no changes to commit. Either unstaged or staged changes will do. This command shows whether any exist:

```bash
git status
```

**2. Run the command and leave the drafting to Claude.**

```bash
/commit
```

The README recommends letting Claude write the message, on the grounds that the commit message analysis learns from the style of your repo. One of the command's steps is examining recent commit messages in order to match that style.

**3. Check the result.** An automated message still needs a reader. The README advises that you always review both the commit message and the changes before pushing.

**4. Repeat while you develop, then change commands.** `/commit` is meant for routine commits during development. Once the work is ready, the README suggests moving to the plugin's `/commit-push-pr` command, which commits, pushes the branch to origin and creates a pull request in one step:

```bash
/commit-push-pr
```

Since that command pushes, do the review from step 3 on your earlier commits before running it.